A platform administrator pipes Claude Code's output into a log file while examining a contractor's repository. No prompt asks whether she trusts the folder, and a script configured inside the repository runs anyway.

That script is a hook, an automatic command defined in the repository's settings files. Piping the output made her session non-interactive, and in a non-interactive session Claude Code skips the workspace trust dialog and treats the folder as trusted. Hooks in the repository's settings files therefore run even in a folder she never trusted.

These sessions count as non-interactive:

* SDK sessions
* `-p` and `--init-only` runs
* sessions with piped or redirected stdout

An interactive session behaves differently, holding back all settings-file hooks until she accepts the dialog. For unattended work with `claude -p` on unfamiliar code, she can review the `.claude/` settings files first, start with `--bare`, or pass `--settings '{"disableAllHooks": true}'`.